The quiz generator of a trivia-night company lives on Google Kubernetes Engine (GKE). A Google service account called `inference-worker` already exists, and the developer needs the pods to present that identity when they ask for Claude API access.

This is the Google Cloud route of Workload Identity Federation, where a Google-signed identity token is exchanged for a short-lived Claude API access token. On GKE, the link between the two identities is an annotation on the Kubernetes `ServiceAccount`:

```yaml
apiVersion: v1
kind: ServiceAccount
metadata:
  name: inference-worker
  namespace: prod
  annotations:
    iam.gke.io/gcp-service-account: inference-worker@my-project.iam.gserviceaccount.com
```

`metadata.name` and `metadata.namespace` identify the Kubernetes account, and `iam.gke.io/gcp-service-account` holds the address of the Google account it is bound to. The manifest alone is not enough: GKE Workload Identity must also be enabled on the cluster for the binding.